`GetRawdataRendererHelper()` returns the helper that the Zoom plugin's meeting-bots guide uses to subscribe a Meeting SDK bot to a specific user's video. The plugin is partner-built and lives in the anthropics/knowledge-work-plugins repository. On that helper the guide sets the resolution to `ZoomSDKResolution_720P`, then calls `subscribe` with the user's ID, the type `RAW_DATA_TYPE_VIDEO` and a new `VideoRawDataDelegate`, the bot's class for handling frames.

```cpp
auto* pVideoHelper = GetRawdataRendererHelper();
pVideoHelper->setRawDataResolution(ZoomSDKResolution_720P);
pVideoHelper->subscribe(userId, RAW_DATA_TYPE_VIDEO, new VideoRawDataDelegate());
```